Each session in the Cloudflare Worker sandbox demo of anthropics/claude-quickstarts needs three jobs done: its tools run, its lease kept alive and its work item stopped at the end. One Durable Object per session covers all three. It launches `toolRunner()` detached through `ctx.waitUntil`, sends lease heartbeats alongside it, and performs a force-stop of the work item on exit. That Durable Object is the `SandboxRunner` class in `src/runner.ts`.